Three Mythos models, Claude Mythos 5.2, 5.1 and 5, can think between tool calls through the Messages API on Microsoft Foundry (hosted on Anthropic) and Claude Models on Google Cloud (Google managed), while Microsoft Foundry (hosted on Azure) lists none. The Claude API has a fourth Mythos model with interleaved thinking that all three of those platforms omit for the feature. That model is Claude Mythos Preview.